A developer at a restaurant group is building two MCP servers. One searches the internal recipe binder, and the other lets cooks swap shifts. He wants to know what ways of letting people in Claude can work with, and whether both servers need the same one.

Claude supports three sign-in options for an MCP server: an API key, OAuth, and no sign-in. Neither server is meant for the public, so no sign-in is out.

The recipe search only has to keep outsiders away. An API key, which is a long password for the server, does that and takes less setup than OAuth. The shift-swap server also has to know which cook is asking, so it needs OAuth, a standard that lets each person sign in with their own account.